A school's IT administrator runs an agent from a scheduler that fires only once an hour. The MCP server it talks to suggests checking every 30 seconds, and she worries that being so late will break the subscription.

It will not. Under the MCP Events extension as accepted in SEP-3415 (Final, created 2026-10-05), `nextPollMs` in an `events/poll` response is a recommendation, and a client MAY poll less often, for example because of its own scheduling limits. Polls carry no server state, so nothing on the server lapses between her hourly runs.

One risk remains. The cursor, the stored position her client sends back, can fall outside the upstream system's retention window if too much time passes. The server reports that with `truncated: true`, which signals that events were skipped, so her agent should check that field after each poll.